# How to Diagnose a Broken Claude Code Slash Command

The command-development skill in the plugin-dev plugin (anthropics/claude-plugins-official) sorts slash command failures into four symptoms. A slash command is a Markdown prompt file that Claude executes when the user types `/command-name`. Find the symptom that matches and work through its checks.

**The command does not appear.** Confirm that the file sits in the correct directory, that its name ends in `.md`, and that its content is valid Markdown. Then restart Claude Code. For a plugin, the correct directory is `commands/`, which Claude Code scans automatically. A file at `commands/foo.md` should show up as `/foo` with the label `(plugin:plugin-name)`. A file one level down, such as `commands/utils/helper.md`, is invoked as `/helper` and carries the label `(plugin:plugin-name:utils)`.

**Arguments are not working.** Look at the positional placeholders first and verify that `$1`, `$2` are written correctly. Compare the `argument-hint` frontmatter field, which documents the expected arguments, with how the command is actually used. Make sure there are no extra spaces.

**Bash execution fails.** Inline bash is written as `!` followed by a command in backticks. Check that the `allowed-tools` frontmatter field includes Bash and that the syntax inside the backticks is right. Run the same command in a terminal first to see whether it works on its own, and check whether it needs permissions that are missing.

**File references do not work.** The `@` prefix includes a file's contents in the command. Verify the `@` syntax, confirm that the path is valid, and ensure the Read tool is allowed. Paths should be either absolute or relative to the project.